A finance lead weighing an AI budget asks a blunt question: what did a large commerce platform actually get out of it? Anthropic's retail guide reports three results from Shopify's use of Claude. First, merchants reach their first sales in days rather than weeks; Claude powers Shopify's Sidekick assistant, which guides new merchants through setup. Second, analytics insights are now accessible without technical expertise, and Claude converts natural-language questions into ShopifyQL queries. Third, employees across departments build sophisticated internal applications in minutes, creating their own tools without waiting for engineering support. These figures and descriptions are the guide's account of Shopify's deployment, covering both the merchant-facing side and Shopify's own staff.